The program policy of Anthropic's Model Safety Disclosure Program on HackerOne is the document to read before submitting a report about a model safety issue in Claude. It covers three things: the scope of the program, the reporting guidelines, and what to include in a report. Anthropic asks reporters to review it first and submit afterward.